Turning a rule off without deleting it takes one frontmatter change: set `enabled: false` in the rule's `.local.md` file, and set `enabled: true` to turn it back on. Any other modification is made by editing that file directly, while deleting the rule means removing the file. For a brand-new rule, the route is the `/hookify` command. These are the management steps for rules in hookify, the plugin in Anthropic's claude-plugins-official GitHub repository.